# Reply to a channel owner whose Claude Tag edit disappeared

Hi Marcus,

You asked why the instructions you changed by hand for Claude in the incidents channel went back to the old text. Our Claude Tag settings for that Slack channel are managed with Anthropic's Terraform provider, through the beta Claude Tag API for Claude Enterprise organizations. The next `terraform apply` undoes most changes made outside Terraform, and that is what reverted yours. Terraform only corrects things after the fact. Claude Tag read-only mode works at the other end, stopping most manual edits before they happen.

If you'd rather own the settings yourself, I can release the channel. I would swap its resource block for the following and run `terraform apply`:

```hcl
removed {
  from = anthropic_beta_claude_tag_slack_channel.incidents

  lifecycle {
    destroy = false
  }
}
```

The `from` line gives the address of the channel resource, and `destroy = false` is what keeps the channel in Claude Tag. Any Bundle attachment resources would need matching blocks.

You suggested that I just destroy the resource instead. That would remove the channel from Claude Tag permanently, along with its settings, sessions, and memory. It would also delete configuration I can't see in Terraform, the channel's list of plugins being one example, which is why anyone planning a removal has to look at the channel in claude.ai first.

You also asked whether removal would get Claude out of the channel. It might not: a removed channel inherits whether Claude is on, so Claude can return. If off is what you want, I'll keep the resource and set `enabled = false` in its `settings`.

Tell me which you prefer.

Dana